**Q: Script retried an Attach Bundle call for Claude Tag. Duplicate attachment now?**

No. If a Claude Tag Bundle is already attached to the Slack channel or Slack workspace in question, attaching it there again returns the existing Bundle Target, which is the record of that attachment. This applies to the Attach Bundle endpoint in the Claude platform's beta organization API:

```
POST /v1/organizations/claude_tag/bundles/{bundle_id}/targets
```

So when your script's first call attached the Bundle and the retry named the same Bundle and the same channel or workspace, the retry handed back the Bundle Target that already existed.